**Q: I've wired up both join and start flows with Zoom's Meeting SDK React Native wrapper. My understanding is that the access token is only mandatory for starting, and the meeting number only for joining. Have I got that straight?**

You have. The Wrapper API Reference in the Zoom plugin, a partner-built Claude plugin in Anthropic's `knowledge-work-plugins` repository, treats those two fields in opposite ways. For `startMeeting(config)`, `zoomAccessToken` is required and `meetingNumber` is optional. For `joinMeeting(config)`, `meetingNumber` is required and `zoomAccessToken` is optional.

Both fields are accepted by both methods, and only their required status changes. The one field that both configs require is `userName`, so a join needs `userName` and `meetingNumber`, and a start needs `userName` and `zoomAccessToken`.